`current_value` and `desired_state` are two values that a Security posture control can have. Security posture is the claude.ai page that compares an organization's Claude settings with Anthropic's recommendations, and a control is one recommended setting or practice. `current_value` holds the control's current value, and `desired_state` holds the recommended value. Controls are also divided into three kinds: automatic, manual, and information-only.